**We run outbound through Clay and keep accounts in Salesforce. Can leads from a page published with the Send plugin for Claude get into those systems?**

According to its Claude marketplace listing, yes. Send, the plugin that publishes HTML created in Claude as a sharable link, can capture leads and export them via webhook, meaning an automated message sent to another system. Both of your tools are among the named destinations. The full list given is Slack, HubSpot, Clay, Apollo, Salesforce, Attio and, more generally, a CRM (customer relationship management system). Webhook is the export method the listing states for all of these destinations.